**Can any engineer on the team connect the EFS bucket?**

*I'm the developer assigned to customer-owned storage on S3, but I'm not an admin of our Anthropic organization. Can I finish this alone, maybe through the API?*

You'll need an admin on either route. In the Claude Console, an Organization Admin is the one who gets the setup file and connects the Amazon S3 bucket. Going through the Admin API doesn't avoid the requirement: each request in this setup uses an access token with the `org:admin` scope, and the account behind that token must have the admin role.

This applies to customer-owned storage in Enterprise Frontier Safeguards (EFS, in beta), which keeps a workspace's Sealed Safety Data in a bucket in your own cloud account.